A car-dealership portal in C# turns Claude API failures into messages for sales staff by reading raw status numbers. The Claude C# SDK has typed exceptions for this in the `Anthropic.Exceptions` namespace:

| Status | Class |
| --- | --- |
| 400 | `AnthropicBadRequestException` |
| 401 | `AnthropicUnauthorizedException` |
| 403 | `AnthropicForbiddenException` |
| 404 | `AnthropicNotFoundException` |
| 409 | `AnthropicConflictException` |
| 413 | `AnthropicContentTooLargeException` |
| 422 | `AnthropicUnprocessableEntityException` |
| 429 | `AnthropicRateLimitException` |
| 504 | `AnthropicGatewayTimeoutException` |
| 529 | `AnthropicOverloadedException` |

`Anthropic4xxException` catches every 4xx and `Anthropic5xxException` every 5xx, such as 500, 504, and 529, so those two blocks go below the specific ones. The portal still needs a number in one situation: for a status with no class of its own, such as 402, it catches `Anthropic4xxException` and compares `StatusCode`.